Warehouse staff using an inventory tool want the agent's stock summary saved on the company server as a text file. The developer currently asks the agent to paste the whole file into a chat message, then copies the text out in PHP.

With Claude Managed Agents, the file can be fetched from the session (the agent's running conversation) instead. The Claude PHP SDK does this in two steps: list the session's files to get a file ID, then download by that ID. The listing takes the session ID as `scopeID` and passes the `managed-agents-2026-04-01` beta.

```php
$files = $client->beta->files->list(
    scopeID: 'sesn_abc123',
    betas: ['managed-agents-2026-04-01'],
);
$content = $client->beta->files->download($files->data[0]->id);
file_put_contents('output.txt', $content);
```

This example downloads the first file in the list and writes the content to `output.txt` with PHP's `file_put_contents`.